**Q: Am I right that cloud recordings are read-only in Zoom's GraphQL beta? What about dashboards, chat channels, groups and reports?**

You're right. The GraphQL reference in the partner-built Zoom plugin, from Anthropic's knowledge-work-plugins repository, shows Cloud Recordings with full query (read) support and no mutations (writes) in the beta Zoom GraphQL API. Dashboards are in the same position: fully queryable, with no mutations. The other three are more limited. Chat Channels, Groups and Reports have only partial query support, and they have no mutations either. So none of these five entities can be changed through GraphQL in the beta, and only Cloud Recordings and Dashboards can be queried in full.